To learn whether the current user is `'host'`, `'coHost'` or `'attendee'`, a Zoom App running in the meeting sidebar (the `inMeeting` context) reads the `role` field, which arrives alongside `screenName` from `zoomSdk.getUserContext()`. For details of the meeting itself, such as its ID in `meetingID` and its topic in `meetingTopic`, the app calls `zoomSdk.getMeetingContext()`. The Zoom Apps SDK reference in the partner-built Zoom plugin, in Anthropic's knowledge-work-plugins repository, shows both calls.

```javascript
const user = await zoomSdk.getUserContext();
console.log('Role:', user.role); // 'host' | 'coHost' | 'attendee'

const meeting = await zoomSdk.getMeetingContext();
console.log('Topic:', meeting.meetingTopic);
```